Cadence, meaning how often a call runs, is a practical test for choosing between the Anthropic CLI (`ant`) and an Anthropic SDK. Claude API work that happens once per deploy or ad hoc goes to the CLI; typical examples are `ant apply`, `list`, `retrieve`, `archive` and the `--debug` flag. Anything repeated for every task or every turn goes to the SDK in application code, where the usual calls are `sessions.create()`, `events.stream()` and `events.send()`.